**Q: When I list plugin marketplaces in the Claude API, members' personal marketplaces show up too, correct? And can I look one up directly?**

Correct on the first point, and yes on the second. Plugin marketplaces are where Plugins live, and List Plugin Marketplaces returns both the organization's own marketplaces and its members' personal ones, newest first:

```
GET /v1/organizations/plugin_marketplaces
```

To retrieve a single plugin marketplace, call Get Plugin Marketplace with its ID in the path:

```
GET /v1/organizations/plugin_marketplaces/{marketplace_id}
```

The two calls return marketplaces. To list the Plugins created under the organization instead, use `GET /v1/organizations/plugins`.